`turn.start`, `skill.prompt` and `session.append` are Claude Code mod hooks that changed in version 2.1.299 (October 14, 2026). `turn.start` began hearing the turns of subagents and teammates as well as the main loop's; `e.agentId` tells them apart and is absent on the main loop. `skill.prompt` began receiving the skill's frontmatter, source, plugin name and file path. `session.append` gained a `queue` door, through which a mod can make the transcript's queue records differ from the prompt as sent.